A clinic scheduler named Tomás asked the office admin to let Claude see the shared appointment calendar. The admin says it's done, and Tomás wants a clear yes or no before he starts relying on it.

The signal to look for in Claude Tag is a name in a list. In a channel where the Google connector is on, Tomás starts a new thread and asks:

```text
@Claude what can you access from this channel?
```

Claude replies with what it can reach from that channel. Once the connector is live, the connected service shows up there by name: Google Calendar in Tomás's case, or Google Drive or Gmail if the admin connected one of those instead. The connector here is the admin-managed one that Claude uses with its own credential, separate from any member's personal claude.ai Google connector. Seeing Google Calendar listed tells Tomás that this shared connector is live.